# Design note: what a group inherits in the Admin Console for Claude Desktop on 3P

In the Admin Console for Claude Desktop on 3P (third-party mode), a group can set its own value for a key that the organization also sets. For two appearance keys, attributes that the group leaves out keep the organization's values.

**Announcements.** `organizationAnnouncement` shows a closable message. Its `placement` is `inline` by default, which is a card on the start screens of Claude and Code, or `modal`, which is a dialog over the whole window. A group's message keeps the organization's `placement` and `id` unless it sets its own. If the organization chose `modal` and a group writes only a `title` and `body`, the group's message is a dialog as well. To get a card, the group sets `placement` to `inline`.

**Status lines.** `sessionStatusLine` runs a program and shows its first line above the message box. Its `platformOverrides` attribute gives a different `command` under `win32`, `darwin` or `linux`. A system that is left out runs the setting's own `command`, which has to be set even when all three systems are listed. Suppose the organization has an override for `win32` and a group sets only `command`. The group's Windows devices go on running the organization's program. The group changes that by also setting the `win32` command:

```json
{
  "sessionStatusLine": {
    "command": "/opt/example/design-status",
    "platformOverrides": {
      "win32": {"command": "C:\\Program Files\\Example\\design-status.exe"}
    }
  }
}
```

The form of these entries matters. A `win32` path begins with a drive letter, whereas `darwin` and `linux` paths contain neither a drive letter nor a backslash. One path in the wrong form, or an unknown name such as `windows`, switches the status line off on every operating system. Older app versions reject the whole setting when `platformOverrides` is present, so it belongs only on fully updated fleets.